**`OAuth callback port <port> is already in use`**

Claude Code prints this message when an OAuth sign-in to a remote MCP server fails because another process holds the port it needs. During sign-in, Claude Code starts a local listener to receive the callback. The message begins:

```text
OAuth callback port <port> is already in use — another process may be holding it.
```

It mostly appears when a fixed callback port has been set through the `MCP_OAUTH_CALLBACK_PORT` variable or `--callback-port`. Without a fixed port, Claude Code picks one that is available.